The policy-library step of `/regulatory-legal:cold-start-interview`, a skill in Anthropic's claude-for-legal repository, opens with a check for existing work. Claude is told to ask whether the user already has an index, such as a spreadsheet, a table of contents or a wiki page, that maps each policy to its owner, and to import it if so. Without one, Claude asks three questions: where policies live (Drive, SharePoint, Confluence, Notion), whether there is a naming convention or index or just files, and who owns which policy, so gaps reach the right person.